**`find-message` in the old admin CLI**

`find-message` is a command in the old admin command-line tool for self-hosted Claude Managed Agents. It worked with release 0.18.0 and fails against 0.20.0. The replacement is `cma-server-admin`, taken from the new release's `.tar.gz` archive. Check runbooks and scripts for calls to the old command while you prepare the upgrade.